**How to bring Claude usage into an existing security or compliance platform**

This procedure applies to an organization that uses Claude and already runs a security or compliance platform with a Claude Compliance API integration. The Compliance API is the interface that powers Claude's integrations with such tools.

1. **Check that the platform is supported.** Providers with Compliance API integrations include Check Point, Cloudflare, CrowdStrike, Datadog, Fortinet, IBM Guardium, Microsoft Purview, Netskope, Okta, Palo Alto Networks, Proofpoint, SentinelOne, Splunk, Wiz and Zscaler, among many others.

2. **Read the guidance.** Anthropic directs Claude customers who want to connect to a supported partner platform to two places: the Help Center, and the Compliance API documentation for Claude Enterprise and the Claude Platform.

3. **Connect and configure the Claude instance.** According to Anthropic, this is how an organization already using one of the supported platforms enables coverage of its Claude usage.

4. **Work in the usual dashboards.** Anthropic says that once the instance is connected and configured, the data flows into the same dashboards and alerting workflows that the organization uses for everything else.

5. **Apply existing policies to conversation content.** One type of data that the Compliance API provides is conversation content from Claude Enterprise, which includes chats, uploaded files and projects. Admin teams can use it to extend to Claude the same security, monitoring and DLP (data loss prevention) policies that already cover their other workplace applications.